**The unpause endpoint on a self-hosted Claude Managed Agents server**

`POST /v1/agents/{agent_id}/unpause` lifts a pause on an agent. Neither the SDK nor the `ant` CLI has a method for pausing, so unpausing is shown as a plain HTTP request. Replace `{agent_id}` with the agent's ID. Here `x-api-key` holds the server API key:

```bash
curl "$ANTHROPIC_BASE_URL/v1/agents/{agent_id}/unpause" \
  -sS \
  --fail-with-body \
  -X POST \
  -H "x-api-key: $ANTHROPIC_API_KEY" \
  -H "anthropic-version: 2026-10-21" \
  -H "anthropic-beta: managed-agents-2026-04-01"
```

The server answers with the agent object, and its `status.type` is `active`.